A meal delivery company's setup script crashed just after registering an Amazon S3 bucket with Anthropic, before it saved the returned identifier. The engineer reran it with identical details, hoping for a new identifier, and the request was rejected.

Anthropic won't accept a second registration of a bucket that is already registered. The first run created an External Storage, Anthropic's record of the bucket for customer-owned storage in Enterprise Frontier Safeguards (beta). To recover it, list the organization's External Storage through the Admin API:

```
GET /v1/organizations/external_storage
```

With cURL, the request sends `anthropic-version: 2026-10-21`, `anthropic-beta: efs-2026-10-01`, and an `org:admin` access token in the `authorization: Bearer` header; the token's account needs the admin role. The engineer finds the existing registration in the list and keeps its `id`, which starts with `estrg_`, for the remaining steps.